`/law-student:case-brief`, a skill in the law-student plugin of anthropics/claude-for-legal, would rather have Claude say "I'm not sure — read it yourself" than invent something about a case. Its reasoning is that case briefs state holdings, rules and reasoning, and that getting these wrong turns the student's outline into a false map. The skill puts it this way: "A brief built on my guess and your good faith is worse than no brief."